**Is there a definitive list of places a URL can come from for the agent's fetch tool to accept it?**

In Claude Managed Agents (beta), `web_fetch` opens only URLs that have already appeared in the session, through one of five sources:

- the text of a user message, including end-user text you relay
- the description of a `user.define_outcome` event
- the address of a web search result
- the text of a page that `web_fetch` returned earlier, if it is not a PDF and shows the full URL
- the result of a custom tool that Claude called directly, unless it is marked `is_error: true`

A URL can count without `https://`, as in `example.com/docs`. A link displayed as words, such as "Contact support," cannot always be opened.